Inference hooks stopped being a beta feature for Claude Enterprise organizations on October 20, 2026. Anthropic's announcement named that organization type only. Inference hooks should not be confused with organization webhooks, a separate Admin API feature with a similar name that was added on the same date and started out in beta.